**IDC Quanta: an overview of the connector**

IDC Quanta is a connector listed in the Claude marketplace on claude.com. It connects Claude to the research library of IDC, and its purpose is to let IDC's research and data be embedded into the answers, outputs and artefacts that Claude produces, with every figure cited to its source. The marketplace page carries an "Add to Claude" button.

The listing calls IDC Quanta "the technology intelligence fabric for AI-enabled enterprises." It also makes two claims about the scale of the library behind the connector: that it is built from 60+ years of market intelligence, and that it draws on more than 15 billion data points. Both numbers are the listing's own description of IDC's holdings.

Using the connector starts with a question written in plain language. Three kinds of result can come back: a sourced answer, a vendor scorecard or a competitive brief. The subjects named for these results are market sizing, vendor evaluation, competitive positioning and forecasts.

Citation appears twice in the listing's description of the product. The opening line says that every figure is cited to the source, and the longer description adds that each figure is linked to the original IDC document. The reason given for the link is "so the analyst behind the number is never lost." A reader who receives a market-size figure through IDC Quanta is therefore meant to be able to follow it back to the IDC document in which it appeared.